Multiagent orchestration runs on twenty models in the Claude Managed Agents beta, where it lets one agent coordinate others in a session. The 4.x models are `claude-opus-4-8`, `claude-opus-4-7`, `claude-opus-4-6`, `claude-opus-4-5-20251101`, `claude-sonnet-4-6` and `claude-haiku-4-5-20251001`. The 5.x models are `claude-opus-5`, `claude-opus-5-5`, `claude-opus-5-6`, `claude-sonnet-5`, `claude-sonnet-5-5`, `claude-sonnet-5-6`, `claude-haiku-5-5`, `claude-fable-5`, `claude-fable-5-1`, `claude-fable-5-2`, `claude-mythos-5`, `claude-mythos-5-1` and `claude-mythos-5-2`. The remaining one is `claude-mythos-preview`.